**`incomplete` and `replayed`: the two stream flags**

`incomplete` and `replayed` are the event fields that tell a streaming client what to keep under Resumable Messages, a Claude API beta.

| Field | Event | `true` means |
| --- | --- | --- |
| `incomplete` | `content_block_stop` | The block is incomplete, so the client leaves it out of `content` |
| `replayed` | `content_block_delta` | The paused response already returned this output |

The first describes a whole block when it closes. The second describes a single delta.